A freelancer maintaining a shop's checkout page has told Claude Code twice that discounts apply before tax, and the totals are still wrong. She is typing a third, more emphatic message.

After two failed corrections of the same thing, the better move in Claude Code is to run `/clear`, which starts over, and write one new prompt. A third correction mostly adds to a conversation that already contains two failed attempts, and Claude keeps re-reading them. A fresh start with a prompt that folds in what she learned works better almost every time:

```text
/clear
```

Her next prompt might read: "Fix the order total in the checkout page. Apply discounts before tax, round only once at the end, and don't change the shipping calculation." The lessons of both failures are in it, without the failed attempts themselves.